A chat interface that stores its own greeting as the opening assistant message, then sends the whole history, gets a 400 from the Claude API. Conversations have to begin with a message whose role is `user`. If the same application mistypes the model ID, the status is 404 instead, and the remedy is a valid identifier such as `claude-opus-5-6`.